**Q: How can users see status lines like "checking the logs next" from Claude Fable 5.2 without seeing its reasoning?**

Set `thinking.display` to `"updates"`, a beta value that returns the progress updates as text while the reasoning stays hidden. Choose `"summarized"` if you want both.

You also need to look in a different block type. Claude Opus 5 returns the text it writes between tool calls as `text` blocks. Claude Fable 5.2 returns that narration as progress-update `thinking` blocks, with at most one before each tool call. Once `thinking.display` is set, have your interface render the `thinking` blocks that sit between `tool_use` blocks, skipping the empty ones.